**Gene mismatch in scArches mapping**

Gene mismatch is one of the issues listed in the troubleshooting table of the scArches reference, a file in the scvi-tools skill of Anthropic's bio-research plugin. scArches (single-cell architecture surgery) maps new single-cell data, called the query, onto a pre-trained reference model without retraining from scratch. The table attributes a mismatch between query genes and reference genes to different gene naming. Its fix is to convert the gene IDs between Ensembl IDs and gene symbols, in either direction, so that both sides use the same naming.